The technology chief of a manufacturing group has spare room in the company's data center and wants Claude running there on dedicated hardware. Her team has never built or run AI systems of that kind, and she wonders whether someone else could do that part.

Anthropic announced that Claude via AWS AI Factories is available for this purpose. It allows enterprises to run Claude in their own data center on a dedicated deployment, and AWS both builds that deployment and operates it. The enterprise supplies the space, power, and cooling. Claude is served through Amazon Bedrock inside the deployment, which is called an AWS AI Factory. The offering is available in approved geographies, so her next step is to contact the company's Anthropic account team.